**Comparisons drawn by the example-skill template for Claude Code**

The example-skill template in Anthropic's anthropics/claude-plugins-official repository separates skills from other extension types, and separates the mandatory parts of a skill from the optional ones.

*Skills, commands and agents*

| Type | How it starts |
|---|---|
| Skill | Model-invoked; Claude uses it autonomously based on task context |
| Command | User-invoked |
| Agent | Spawned by Claude |

Unlike the other two, the template says, skills supply contextual guidance that Claude works into its responses.

*Frontmatter fields in SKILL.md*

Frontmatter is the block of fields at the top of a skill's `SKILL.md` file.

| Field | Status | Content |
|---|---|---|
| `name` | Required | Skill identifier |
| `description` | Required | Trigger conditions: when Claude should use the skill |
| `version` | Optional | Semantic version number |
| `license` | Optional | License information or reference |

Of these four, `description` is the one singled out as crucial, since it is what tells Claude when to invoke the skill. The template advises putting three kinds of content in it: the specific phrases a user might say, keywords that signal relevance, and the topic areas covered.

*Optional supporting files*

A skill's directory may also hold extra material next to `SKILL.md`, and each item has its own role. `README.md` is for additional documentation. The `references/` folder holds reference materials, such as `patterns.md` in the template's layout. The `examples/` folder holds example files, such as `sample.md`, and `scripts/` holds helper scripts, such as `helper.sh`.